**Are we paying for hidden reasoning? Our Claude Sonnet 5.5 logs show `thinking` blocks even though every request sends `"between_tools"`.**

Those blocks aren't up-front reasoning. On the Claude API, `"thinking": {"type": "between_tools"}` means that Claude Sonnet 5.5 does not think before responding. The model still writes short notes between its tool calls, called progress updates, and the API delivers each one as a `thinking` block that holds summary text. Seeing them in a tool-using turn is expected and doesn't mean the setting was ignored.

Your code has one job with them: send the blocks back unchanged with the rest of the turn. Editing or dropping them while you assemble the next request is the thing to avoid.